**The continuation response in programmatic tool calling**

A continuation response is what the Claude API returns after your client supplies a result to paused code in programmatic tool calling, the feature in which Claude's code calls your tools from a code execution container (`code_execution_20260120` or later). The code picks up where it paused and processes your result. The response then takes one of two forms: it pauses again with more programmatic `tool_use` blocks for you to answer, or the code execution completes and Claude continues the turn.